The Claude for Manufacturing `onboarding` skill has a rule for questions that a document has already settled. If a file handed over in Step 2, the document drop, contains the answer, Claude is to ask the question as "confirm or correct" and name the file. The skill's example reads: "Your quality manual says AS9100 Rev D, certificate expiring March 2027 — still right?" The user is never to be asked to retype what they just handed over.